A person approving a tool from a plugin's remote MCP server, in Chat or in Cowork's Manually approve mode, gained a broader option in Claude Desktop v6.28899.2, released 2026-11-19 for third-party (3P) deployments. The approval reaches unattended scheduled Cowork tasks too, unless the organization has set `mcpScheduledTaskApprovalLifetimeDays`. An organization that doesn't want it sets `mcpPersistentAlwaysAllowEnabled` to `false`. The option is labeled "Allow for all tasks".